**How do I make one session stop launching workflow runs for good? It's self-hosted Claude Managed Agents, and new runs appear after I end the old ones.**

Archive the session. The `end-run` subcommand of `cma-server sched` ends open workflow runs (background executions of a script that the agent wrote to start many agents, part of the dynamic workflows beta), either one run or all of a session's runs with `--all`. It doesn't take away the agent's ability to start another, and an agent that has workflows can do so without being asked. Archiving the session is what prevents a further run. Save any files that you need from the session first, then archive it.